Priya, a help desk technician at a hospital network, must confirm that a new hire's laptop uses the work account rather than a personal one. Her organization is on a Claude Enterprise plan and is preparing for the HIPAA configuration, a setting for organizations that handle protected health information under a Business Associate Agreement with Anthropic.

The `/status` command in Claude Code answers her question. She opens a terminal, runs `claude`, enters `/status` at the prompt, and reads the **Status** tab. The `Login method` and `Organization` lines appear when the session is signed in with a claude.ai account. For a Claude Enterprise account, `Login method` reads `Claude Enterprise account` and `Organization` shows the organization.

The check matters because the HIPAA configuration takes effect only when a developer signs in with a Claude Enterprise account and Claude Code connects directly to the Claude API.